`anthropic.BetaAgentVersionListParams{}` is the params value, left empty, that the Anthropic Go SDK passes to `client.Beta.Agents.Versions.ListAutoPaging` to walk the version history of a Claude Managed Agents (beta) agent. The loop advances with `iter.Next()` and reads each item with `iter.Current()`, printing its number and its update time in RFC 3339 format. Errors are checked afterward through `iter.Err()`.

```go
iter := client.Beta.Agents.Versions.ListAutoPaging(ctx, agent.ID, anthropic.BetaAgentVersionListParams{})
for iter.Next() {
    version := iter.Current()
    fmt.Printf("Version %d: %s\n", version.Version, version.UpdatedAt.Format(time.RFC3339))
}
if err := iter.Err(); err != nil {
    panic(err)
}
```